A home-renovation estimator has one model draft each quote and lets it seek guidance from another model on structural questions. The developer upgraded the drafting model to Claude Sonnet 5.5, left the consultant on Claude Opus 4.7, and began receiving 400s from the Claude API.

This arrangement is the advisor tool: the executor model does the work, and the tool's `model` field names the advisor. With a Claude Sonnet 5.5 executor, these advisor `model` values return a 400:

- Claude Opus 4.8
- Claude Opus 4.7
- Claude Opus 4.6
- Claude Sonnet 5
- Sonnet 4.6

Moving the advisor from Claude Opus 4.7 to Claude Opus 4.8 would not clear the error, since both are on the list. The advisor tool's `model` has to change to one outside these five.